For a weekly review, an operations analyst fills a spreadsheet by hand with which model each agent used, how much it wrote and what it cost. The runs are multiagent sessions in Managed Agents (beta), where an orchestrator delegates to workers.

The thread list already holds those columns. Each thread exposes its model as `agent.model.id`, its output tokens as `usage.output_tokens` and its cost as `usage.list_cost`. In Python:

```python
threads = list(client.beta.sessions.threads.list(session_id, betas=BETAS))
for t in threads:
    role = "orchestrator" if t.parent_thread_id is None else "worker"
    cost = float(t.usage.list_cost.amount) / 100  # cents to dollars
    print(role, t.agent.model.id, t.usage.output_tokens, f"${cost:.2f}")
```

Grouping by role gives a per-role cost report. For the workers' share of input, she totals each thread's uncached, cache-read and cache-write input tokens, then divides the workers' sum by the workers' and orchestrator's combined input.